**Checking which scopes an OAuth login granted**

After signing in to a remote MCP server, a developer may want to confirm that authorization succeeded, see which client was dynamically registered with the authorization server, and read the list of granted scopes. All three appear together once the OAuth flow is complete, in the MCP Inspector view named Connection Info.